Options-only requests to `/claude-api latency-optimize`, the subcommand for shortening waits in Claude API applications, get a narrow reply. After "just list the levers", it returns the levers (changes that can cut latency) that suit the workload, usually a handful, on one line each with the risk attached. After "links are all I need", it returns documentation links for those levers with a few words apiece, the Reduce Latency page first and any page that fails to load omitted. Then it stops, having edited nothing, run nothing and planned nothing.